**Q: If my professor sets the posture to `assist`, Claude writes the whole memo including the application and conclusion, correct?**

No. In the `memo` skill of the legal-clinic plugin in Anthropic's anthropics/claude-for-legal repository, setting `pedagogy_posture` to `assist` in the supervisor guide tells Claude to produce the memo scaffold in IRAC form (Issue, Rule, Application, Conclusion) along with the framework rule statement, and to flag items for student review. You learn by editing and reviewing that material. The `[STUDENT ANALYSIS]` and `[STUDENT CONCLUSION]` blocks are always left blank by design, and `assist` does not change that. Applying the law to the facts and reaching a conclusion remain your work.